**Q: We only run Sonnet and Haiku. I figured older versions would handle a system message in the middle of the chat on at least one cloud platform. True?**

None of the platforms below lists an older version. For mid-conversation system messages, where a `role: "system"` message is appended inside `messages`, the only Haiku model listed is Claude Haiku 5.5, and the only Sonnet models are Claude Sonnet 5.6 and Claude Sonnet 5.5. That holds on each of these:

- Amazon Bedrock (bedrock-runtime), through InvokeModel only, not Converse
- Claude Platform on AWS
- Claude Models on Google Cloud (Google managed)
- Microsoft Foundry (hosted on Anthropic)
- Microsoft Foundry (hosted on Azure)

With a Sonnet or Haiku version that isn't supported, either migrate to one of those three models or put the instruction in the top-level `system` field.